Reading test results without claiming more coverage than the tests provide is a stated aim of one skill in Claude's Voiceflow plugin. That skill is also the one to use when a user wants to create or run saved tests and evaluations in Voiceflow, or to define the quality criteria for them. On the plugin's claude.com marketplace page, it goes by the name voiceflow-evaluations.